**Filling an empty custom artifact from a spreadsheet**

*Question:* New tracker, built as a Claude artifact. Forty rows sitting in a spreadsheet. Do I retype them?

*Answer:* No. Attach the spreadsheet in your conversation with Claude and ask for it to be loaded, for example: "Load these forty rows into the tracker." Claude then adds the rows to the tracker's saved entries. This works for a custom artifact (an interactive page Claude built for your request) that saves entries, and saving entries requires a paid plan. If your tracker doesn't save anything yet, first tell Claude what the artifact should keep, then attach the spreadsheet and make the request.